Users of Claude Code v2.1.290 or later have two ways to control the automatic compaction of large, idle terminal conversations. To stop it altogether, they put `"idleCompaction": false` in settings.json. To keep it but move the size threshold away from its 200K-token minimum, they use `CLAUDE_CODE_IDLE_COMPACT_MIN_TOKENS`. The changelog entry describing both appears under version 2.1.299, next to the entry for idle compaction itself.